**Migrating to Claude Models on Google Cloud (Anthropic managed). Does our old usage report job survive, and can traces reach our observability tool?**

If the job reads message usage from the legacy Usage and Cost API, yes: its usage endpoint, `/v1/organizations/usage_report/messages`, can be called on this platform. Repoint the job at the organization-level base URL and switch it to the platform's credentials. The beta Usage and Cost Analytics API is callable there too, on `/v1/organizations/analytics/usage` and `/v1/organizations/analytics/cost`.

For tracing, use the telemetry destinations API. Its endpoints are available on Google Cloud and let you send OpenTelemetry traces to your observability platform.